Some research queries have many correct answers, and an agent that must find every one of them by web search needs to plan and carry out multi-step searches systematically. Scoring such work means weighing two things: how accurate the returned answers are and how complete the search was. An F1 score does this by balancing precision and recall. It is the metric of DeepsearchQA, one of two benchmarks on which Anthropic tested dynamic filtering for web search in February 2026.